Where does a team find migration steps if it chose `claude-opus-5-5` over `claude-opus-5-6` to replace Claude Opus 4.5 on the Claude API? Largely in the same place as teams that chose the newer model. After the deprecation of November 23, 2026, Anthropic pointed to one list of changes and said that most of them also apply to Claude Opus 5.5. Since some do not, the team should also read "What's new in Claude Opus 5.6" to see how the models differ. The list itself is the Claude Opus 5.6 migration guide.